# Troubleshooting: Claude in Chrome shows no plan to approve

**Symptom.** You expected Claude in Chrome to present a plan with an "Approve plan" button, but it began working without one.

**Cause 1: the mode is Auto.** The Cowork side panel, the version of the side panel that runs as a Claude Cowork session, defaults to the "Automatically approve" permission mode. To be asked before each action, switch to "Manually approve" (Manual), previously called "Ask before acting," in which Claude pauses for approval and you allow or deny each request. The side panel remembers the new mode for future sessions.

**Cause 2: you are in Manual, but in the Cowork side panel.** Manual looks different in the two side panels.

- *Classic side panel:* Claude builds a plan from your prompt, listing the websites it may access and its approach. "Approve plan" starts the work. "Make changes" rejects the proposal so that you can prompt again with corrections.
- *Cowork side panel:* No plan is offered for approval. Claude may ask a question or two to clarify the request, then begins and asks before each action.

In this second case nothing is broken. Your control comes through the individual requests, each of which offers three answers: Allow all for this website, Allow this time only, or Deny.

**What still protects you without a plan.** In Manual mode in the Cowork side panel, Claude continues to check with you before sensitive actions like downloading a file or entering sensitive information into a page. Some actions are blocked whichever permission mode is selected.